**Recognizing Anthropic's key checks in AWS CloudTrail**

An access-denied error in an audit log usually deserves attention. Customer-managed encryption keys (CMEK), which an organization holds in its own key management service and lets Anthropic call, create one predictable exception when the key is in AWS KMS.

On Claude Platform and Claude Enterprise, Anthropic checks the key at three moments: when someone verifies it, when someone attaches it to a workspace, and when someone views it on claude.ai. The third trigger is easy to overlook because viewing changes no setting. Every check writes four access-denied errors to AWS CloudTrail, and those errors are expected.

An expected error is identified by three fields that must all match:

| CloudTrail field | Value to match |
| --- | --- |
| `requestParameters.encryptionContext.associatedData` | `Y21lay12YWxpZGF0aW9u` |
| `userIdentity.accountId` | `915198916910` |
| `resources.ARN` | `arn:aws:kms:<REGION>:<AWS_ACCOUNT_ID>:key/<KEY_ID>` |

The placeholders in the ARN stand for the region, AWS account ID and key ID of the organization's own key.

The first row is the most distinctive, which makes it tempting as a one-line filter. It is insufficient alone, because any caller can set `associatedData` to `Y21lay12YWxpZGF0aW9u`. A filter built on that field only would hide a denied call from an unrelated caller who supplied the same string. Requiring `userIdentity.accountId` and `resources.ARN` as well limits the filter to events with the expected calling account and the expected key.

Consider a denied event that carries the right `associatedData` and the right key ARN but an account ID other than `915198916910`. Two of three fields match, so the event doesn't qualify as an expected error and stays in the log view.